Before approving a new tool, a platform engineer wants to trace what her server does from the moment a research request arrives until the cleanup is finished. In the Archil EDGAR demo from anthropics/claude-quickstarts, the control plane is a normal self-hosted environment, which is a work queue that a host process polls with `ant beta:worker poll`.

Once per claimed session, the script `on-work.py` takes these steps:

1. It creates an Archil sandbox.
2. It mounts the SEC filings disk at `/mnt/edgar` with `archil mount --shared`.
3. It runs `archil checkout reports/<session>` to get write access to that session's report directory.
4. It runs `ant beta:worker run` until the session idles.
5. It checks the directory back in with `checkin`, unmounts the disk and deletes the sandbox.

Each session gets its own short-lived sandbox, and the report stays on the disk.